Exposing a family of URIs, for example one per user, in a Model Context Protocol (MCP) server on the TypeScript SDK v2 means using a URI template whose matched variables become the handler's second argument. A single fixed URI such as `"example://teams"` needs only a `(uri, ctx)` handler. Either way the handler returns `{ contents: [{ uri: uri.href, mimeType, text }] }`, and both are registered with `server.registerResource`, the template form taking a `ResourceTemplate`. The `apiRequest` helper below fetches from the upstream API.

```typescript
server.registerResource(
  "example-user",
  new ResourceTemplate("example://users/{userId}", { list: undefined }),
  { title: "User profile", description: "One Example user by ID", mimeType: "application/json" },
  async (uri, { userId }, ctx) => {
    const user = await apiRequest<unknown>(`users/${userId}`, {}, ctx.mcpReq.signal);
    return { contents: [{ uri: uri.href, mimeType: "application/json", text: JSON.stringify(user) }] };
  }
);
```